The Claude Messages API is stateless, meaning that a request does not automatically see the turns of earlier requests. To hold a multi-turn conversation, send the full conversation history in `messages` every time. The exception is when you use a message thread. In the Anthropic Python SDK, a second turn includes the first exchange:

```python
response = client.messages.create(
    model="claude-opus-5-6",
    max_tokens=16000,
    messages=[
        {"role": "user", "content": "My name is Alice."},
        {"role": "assistant", "content": "Hello, Alice."},
        {"role": "user", "content": "What's my name?"},
    ],
)
```